Hours spent each week on CRM (customer relationship management) updates and task assignments were what one customer wanted to take away from their CFPs, or certified financial planners, so that they could talk to clients and engage in planning. In a statement published by Anthropic, this customer said they had seen nothing earlier that sat on top of the whole stack and did that work across it with the compliance controls they needed built in. The product they credited was Claude for Financial Advisors.